**How fast does Anthropic say AI can turn a vulnerability into an exploit, and at what cost?**

According to Anthropic's guide "Zero Trust for AI agents," frontier AI models are compressing the timeline between vulnerability and exploit "from months to hours, at a marginal cost measured in dollars." The claim has two parts. One concerns time: work that took months is shrinking toward hours. The other concerns money: the marginal cost of that work is low enough to count in dollars. Anthropic uses this to support its broader argument in the guide that threats are accelerating and that perimeter-based defenses can't keep up with them.